**From randomization to final analysis: a timeline from the clinical-trial-protocol skill**

Anthropic's clinical-trial-protocol skill, part of the anthropics/healthcare repository, has Claude write the statistical plan of a preliminary protocol in Step 4. Several of its rules apply to a particular stage of the trial.

**At baseline.** Section 9.4.5 defines Table 1, with columns for the Intervention Arm, the Control Arm and the Total. It reports demographics, disease characteristics, prior treatments, and baseline efficacy and laboratory values, using n (%) for categories and mean ± SD with median (range) for continuous measures. The table is purely descriptive. The skill rules out tests and p-values between arms on the grounds that randomization ensures balance.

**At each interim look, if any are planned.** Section 9.4.6 carries a table that fixes, for every look, the timing, the information fraction, the efficacy and futility boundaries, and the alpha spent. Because the data are examined more than once, p-values and confidence intervals are adjusted for multiple looks.

**If the trial stops early.** The report gives the reason, the results and the analyses conducted. Estimates are adjusted for early stopping bias where that applies.

**When outcomes are missing.** Section 9.4.10 names a primary method that suits the endpoint and design, justified by expected missingness patterns and the literature. For a continuous endpoint measured at several timepoints, MMRM (Mixed Model for Repeated Measures) uses all data, imputes nothing and assumes values are missing at random (MAR). Multiple imputation makes the same MAR assumption, running 20-50 imputations with MICE or a similar method and combining them via Rubin's rules. LOCF (last observation carried forward) assumes a participant does not change after dropout, and the skill generally does not recommend it unless it is the field standard.